Following AWS's setup guide covers the setup of Enterprise Frontier Safeguards (EFS), plus storage, keys, and Safety Cases, for an Amazon Bedrock customer in the beta. One more item calls for a separate look if the customer intends to use it. That item is the Cyber Verification Program, and the step is to check what the program needs on the Amazon Bedrock platform.